Getting a Zoom App approved for the Zoom Marketplace depends on meeting security requirements. A developer preparing for approval has to deal with the HTTP headers that responses carry, the configuration of the Content Security Policy (CSP), the way cookies are secured and the place where tokens are stored. These topics are covered in the security guide of the `zoom-apps-sdk` skill, part of the partner-built Zoom plugin in the anthropics/knowledge-work-plugins repository.